**Q: My parser treats all the artifact settings in Compliance API updates as true/false, and it just choked on `"1970-01-01T00:00:00Z"`. Bad data?**

The data is valid, and the assumption in your parser needs an exception. In `ClaudeOrganizationSettingsUpdated` activities from `GET /v1/compliance/activities`, the update type `artifact_listed_by_default_since` holds date-time strings rather than booleans. It records the time from which artifacts shared across the Claude organization are listed by default.

Artifacts created before the `current_value` time are not listed by default, and `1970-01-01T00:00:00Z` covers all of them. A null `previous_value` means no time had been set.

```json
{
  "type": "artifact_listed_by_default_since",
  "previous_value": null,
  "current_value": "1970-01-01T00:00:00Z"
}
```

This entry shows the time being set where none existed, with a value that covers every artifact.